**The self-hosted environment runner in the Anthropic Python SDK**

The self-hosted environment runner consists of three beta pieces, all async only, for running a managed agent's tools locally against a self-hosted environment:

- `client.beta.environments.work.worker(...)` is the full worker. It polls for work, prepares each session, runs your tools and keeps the work item alive.
- `client.beta.sessions.events.tool_runner(...)` is the session tool runner. It executes the tool for each call a session is waiting on and posts the result.
- `client.beta.environments.work.poller(...)` handles polling only. It claims work items and yields each one.

Use them through an `AsyncAnthropic` client.